**A failing automatic check with the risk accepted**

An organization can have a security control whose automatic check does not pass while an accepted risk for that control is in effect. The Claude Compliance API gives this combination its own `status` in the output of `GET /v1/compliance/organizations/{organization_id}/security_posture`: `failed_check_accepted_risk`. It is distinct from `attested_accepted_risk`, which is used for a manual control, one that only a person can check, attested as Accepted risk.